**I named my Claude API memory store "Q3 Sales & Leads!!2026". What folder will the agent see inside a Managed Agents session?**

The directory sits under `/mnt/memory/`, and its slug comes from the store's `name` by two steps. First the name is lowercased. Then each run of characters that aren't ASCII letters or digits collapses into a single hyphen, however long the run is. Applying that to your name, the space-ampersand-space becomes one hyphen and so does `!!`, which gives `q3-sales-leads-2026`.

To get the exact path, read the `mount_path` field on the session's memory store resource. Memory stores are a beta feature of the Claude API, enabled with `agent-memory-2026-07-22` or `managed-agents-2026-04-01` in the `anthropic-beta` header.